**A colleague said `ultracode` is just `max` effort under another name. True?**

That's a mix-up. In Claude Code, `--effort ultracode` requests `xhigh` effort with ultracode turned on, so the underlying level is `xhigh`. `max` is its own separate option of the `--effort` flag.

```bash
claude --effort ultracode
```

This value requires Claude Code v2.1.203 or later, so run `claude update` first if your install is older. The general rules for `--effort` hold here as well: available levels depend on the model, and the choice applies to the current session without persisting.